A wealth manager wants the list of client benefits on one slide to show ticks instead of round dots.

The pitch-deck skill in the Pitch Agent plugin (GitHub repository anthropics/financial-services) has a PowerPoint XML Reference with a pattern for this. Bullets are set per paragraph, in the paragraph properties element `<a:pPr>`:

```xml
<a:p>
  <a:pPr marL="342900" indent="-342900">
    <a:buFont typeface="Wingdings" panose="05000000000000000000" pitchFamily="2" charset="2"/>
    <a:buChar char="&#252;"/>
  </a:pPr>
  <a:r>
    <a:rPr lang="en-US" sz="1400" dirty="0"/>
    <a:t>First bullet point</a:t>
  </a:r>
</a:p>
```

`<a:buFont>` picks Wingdings as the bullet font, and `<a:buChar>` picks character `&#252;`, which is the checkmark in Wingdings. The pattern pairs `marL="342900"` with `indent="-342900"`. Every paragraph in the list carries the same `<a:pPr>` block; the reference's two-item example repeats it for the second point. As with any direct XML edit, the reference says to change a backup copy, never the original file.